A solar installer's infrastructure lead has finished the AWS and Anthropic settings for a quote-letter drafter on EC2 and wants proof before handing over to the app team. Two shell commands verify a Claude API Workload Identity Federation (WIF) setup with no Anthropic SDK involved. They must run inside the workload, because AWS Security Token Service (STS) uses its ambient credentials. The AWS CLI prints a JSON Web Token (JWT), and `curl` posts it for exchange:

```bash
JWT=$(aws sts get-web-identity-token \
  --region us-east-1 \
  --audience "https://api.anthropic.com" \
  --signing-algorithm RS256 \
  --duration-seconds 300 \
  --query WebIdentityToken --output text)

curl -sS https://api.anthropic.com/v1/oauth/token \
  -H "content-type: application/json" \
  -d @- <<JSON
{
  "grant_type": "urn:ietf:params:oauth:grant-type:jwt-bearer",
  "assertion": "$JWT",
  "federation_rule_id": "fdrl_...",
  "organization_id": "00000000-0000-0000-0000-000000000000",
  "service_account_id": "svac_...",
  "workspace_id": "wrkspc_..."
}
JSON
```

An `access_token` starting with `sk-ant-oat01-`, plus `expires_in` in seconds, confirms that the setup works.